A lookup table that maps Claude API error codes to actions will not stay exhaustive, because new codes can be added. Give it a default branch that uses the error `type` or the HTTP status, and send errors without any code down that branch too. The `type` check must also tolerate unfamiliar values: under the API versioning policy, new types can appear and values in the error objects can expand. To see every code that `error.details.error_code` can hold, consult `ErrorDetails` in the API reference.